Replying to a customer review, publishing a post or a photo, and changing opening hours or other business details are all edits to a Google Business Profile. One Claude marketplace plugin performs these edits from Claude and, by its listing's account, holds every change until the user approves it. That plugin is Google Business Profile by Markifact, and the listing credits these actions to Markifact's Google Business Profile MCP.